**Q: My team reaches Claude through a cloud provider instead of going to Anthropic directly. Which platforms got the feature that makes Claude cite passages from your documents?**

That feature is Citations, and it was announced on three platforms in two steps. Anthropic's announcement dated June 23, 2025 said that Citations was generally available on the Anthropic API and on Google Cloud's Vertex AI. An update dated June 30, 2025, one week later, added that it was now available in Amazon Bedrock as well. As of that update, the list was the Anthropic API, Vertex AI and Amazon Bedrock.